**Planning memo: scheduling 250,000 survey classifications with Claude batches in Java**

**Splitting the work.** Claude's Message Batches API processes groups of Messages API requests asynchronously, and one batch holds up to 100,000 requests or 256 MB. Our 250,000 survey answers therefore need at least three batches, and more if any of them would pass 256 MB.

**Setting the deadline.** Most batches are done inside 1 hour, but processing may last as long as 24 hours. We promise the report on the basis of the 24-hour figure.

**Submitting and waiting.** The sketch below shows a single request for brevity; `client` is an initialized Java SDK client. `create(...)` returns a `MessageBatch` whose `id()` and `processingStatus()` are available at once.

```java
import com.anthropic.models.messages.batches.BatchCreateParams;
import com.anthropic.models.messages.batches.MessageBatch;

MessageBatch batch = client.messages().batches().create(BatchCreateParams.builder()
    .addRequest(BatchCreateParams.Request.builder()
        .customId("survey-000001")
        .params(BatchCreateParams.Request.Params.builder()
            .model("claude-opus-5-6")
            .maxTokens(16000L)
            .addUserMessage("Classify this answer by topic: the checkout page is slow")
            .build())
        .build())
    .build());

while (!batch.processingStatus().equals(MessageBatch.ProcessingStatus.ENDED)) {
    Thread.sleep(60_000);
    batch = client.messages().batches().retrieve(batch.id());
}
System.out.println("Succeeded: " + batch.requestCounts().succeeded());
```

**Notes for the implementer.** The loop pauses for a minute and then replaces `batch` with the object that `retrieve(batch.id())` returns, which is how it sees a newer status. The exit test calls `equals` because `processingStatus()` returns a class, not a Java enum. Once the status is `ENDED`, `batch.requestCounts().succeeded()` reports how many requests succeeded, and we compare that number with the count that we submitted.